**Applying network policies to MCP-specific fields**

A rate limiter or web application firewall (WAF) cannot enforce a policy on Model Context Protocol (MCP) fields while those fields are absent from the HTTP headers. Observability tools face a similar limit and see only part of the picture of MCP traffic patterns. Both shortcomings are named as motivations in SEP-2243, dated 2026-02-04, whose remedy is to mirror key JSON-RPC fields into headers so standard network infrastructure works with Streamable HTTP traffic through existing mechanisms.